A pool company's office manager reads everywhere that the holiday quarter is the time to advertise, yet her phones go quiet in November. The content-strategy skill in Anthropic's Small Business plugin addresses this with a gotcha about seasonal benchmarks that don't fit a niche. "Retail peaks in November" is true for many businesses, the skill says, but not all. Its examples are a tax prep service, which peaks in March, and pool companies, which peak May–August, so Q4 benchmarks don't apply to them. Generic benchmarks steer a business wrong, so the skill tells Claude to always ask the user, "Does this seasonality match your reality?" For a pool company, the suggested confirmation is "Do your sales match May–August peak?"